Jonas wants most tools in Claude Code to give up after two minutes, but his video-rendering MCP server needs far longer. So far he has been editing his shell profile and relaunching whenever he switches tasks.

Claude Code supports both limits at once. The environment variable `MCP_TOOL_TIMEOUT` sets the general timeout, in milliseconds, for MCP tool execution:

```bash
export MCP_TOOL_TIMEOUT="120000"
```

A per-server `timeout` field in `.mcp.json` overrides that variable for one server. Jonas gives the rendering server a `timeout` of 1800000, or 30 minutes, while the other servers keep the two-minute limit.

The two settings treat very small numbers differently. For the environment variable, a value below 1000 is floored to one second. For the per-server field, a value below 1000 is ignored. Typing `30` in the field while thinking in minutes would therefore override nothing.